Preserved thinking determines which thinking blocks, the reasoning that your code sends back from earlier turns, Claude can use. It is available only on select models: Claude Fable 5.2, Claude Mythos 5.2, Claude Fable 5.1, Claude Mythos 5.1, Claude Opus 5.6, Claude Opus 5.5, Claude Sonnet 5.6, Claude Sonnet 5.5, and Claude Haiku 5.5. Platforms differ in which of the nine they cover. The Claude API lists all of them, for example, while Claude Platform on AWS lists seven.